**Half a reply, then silence: what to send next**

Text was streaming in and then the socket died with no `message_stop`. On a message thread (Claude API, beta), resend the same continue request first, with its new messages and `previous_message_id` unchanged. That retry is not something the SDK thread helper does after a dropped stream. Move on to a new create request holding the whole conversation when the retry fails with one of two errors: `thread_continue_in_flight` or `thread_already_continued`. An exception covers strict tools and JSON output formats, where the thread shouldn't be continued after a drop.